`tool_choice` (`toolChoice` in Java and PHP, `ToolChoice` in C# and Go) can't force a tool call on Claude Opus 5.6. Its types `any` and `tool` produce a 400 error, and the token counting endpoint rejects them as well:

```text
tool_choice: type "tool" and "any" are not supported for this model.
```

For code migrating from Claude Opus 5, 4.8, 4.7, 4.6, 4.5, 4.1, or Claude Sonnet 5, this counts as a breaking change.